**Putting the question in the same space as the documents**

When a user asks a question, a retrieval-augmented generation (RAG) flow must turn it into an embedding, a numerical vector of its meaning, that lives in the same embedding space as the stored document chunks. Claude Academy's course "Claude with Google Cloud's Vertex AI" meets this requirement by sending chunks and question through one and the same Python function, `generate_embedding`:

```python
embeddings = generate_embedding(chunks)
user_embedding = generate_embedding("What did the software engineering dept do last year?")
```